Step 1 of setting up Enterprise Frontier Safeguards (EFS, in beta) customer-owned storage on AWS, updating your AWS organization's policies, isn't needed by everyone. It applies when a resource control policy (RCP) denies AWS STS actions to principals outside the organization. In that case, add an exception for Anthropic's account, `804820989669`. Without it, AWS rejects Anthropic's requests to assume your IAM roles, no matter what their trust policies say. An organization with no such RCP moves directly to creating the bucket and its KMS key.